More than 1,600 manager hours per quarter were freed at one company when manual roleplay sessions gave way to AI-driven practice. Those hours had gone into running repetitive practice sessions for sales staff. Participation came to 94% among a group of over 3,000 sales reps. The company was Snowflake and the tool was Yoodli, an AI roleplay platform built on Claude, as reported in Anthropic's case study on Yoodli.